**Matching the credential to the payer in linked billing**

To pay for a Claude API request yourself in Claude Platform linked billing (beta), authenticate as your app's operator service account. When you authenticate as a customer instead, the only user profile that the request may name is that customer's. Breaking either rule gives a 400 `invalid_request_error` with no error code. That covers a request with `bill_to: "self"` and a request naming a different profile, whenever the credential is a customer's access token.